Nadia, a backend engineer, runs Claude Code three ways: typing in the terminal, scripting `claude -p` in a nightly job, and handing searches to subagents. She wants to know whether all of these remember already-processed context for the same length of time.

They may not. Claude Code's prompt cache, which reuses request content that the API already processed, has a time to live (TTL), and Claude Code decides it per request. Every request falls into one of two fixed buckets:

- **Main conversation**: interactive turns, non-interactive `-p` runs, Agent SDK turns, and the helpers that Claude Code runs inline with them.
- **Everything else**: requests outside that conversation, such as subagents, workflows, in-process teammates, forks, compaction, and session titles.

Nadia's typed turns and her nightly `-p` job therefore belong to the first bucket. Her subagents belong to the second, which has its own default and its own controls.